A data-science student's chart tool returns a readable sentence followed by numbers, and he needs his in-chat drawing code to pick out only the numbers.

The display-only chart template of the `build-mcp-app` skill (mcp-server-dev plugin, anthropics/claude-plugins-official) packs both into one text content block: a human-readable summary line, a blank line written as `\n\n`, and then `JSON.stringify` of the data points. The blank line marks where the JSON begins. Inside the widget, the `app.ontoolresult` handler, which receives the tool's result, reads `content[0].text`, moves two characters past the start of the blank line, parses the remainder and draws on a `<canvas>`:

```javascript
app.ontoolresult = ({ content }) => {
  const text = content[0].text;
  const jsonStart = text.indexOf("\n\n") + 2;
  const points = JSON.parse(text.slice(jsonStart));
  drawChart(document.getElementById("chart"), points);
};
```

The template leaves the body of `drawChart(canvas, points)` for him to fill in.